**Q: Moving a PHP job to Ruby. `runUntilDone()` becomes `run_until_finished`, and the rest stays the same, right?**

The return value changes, so the code that follows the call must change too. In the Claude Ruby SDK, the tool runner (a beta helper that runs tools and returns their results to Claude) provides `runner.run_until_finished`, which hands back all messages from the run. PHP's `runUntilDone()` returns just the final message, as do Python's `until_done()`, C#'s `RunUntilDoneAsync()` and Go's `RunToCompletion(ctx)`. Treat the Ruby result as a collection:

```ruby
all_messages = runner.run_until_finished
all_messages.each { |msg| puts msg.content }
```

The `content` belongs to each message in that collection. The `runner` variable here comes from `client.beta.messages.tool_runner(...)`.